**Four forms of a `predefined_agents` entry**

`predefined_agents`, under either `subagents` or `workflows` in Claude Managed Agents (beta), accepts entries in four forms:

* `{"type": "agent", "id": agent.id}` references a previously created agent.
* `{"type": "agent", "id": agent.id, "version": agent.version}` pins a specific version.
* `agent.id` as a plain string is shorthand for the first form.
* `{"type": "self"}` lists the agent itself, so copies of it can do the work.

These lists are part of the `multiagent_20261001` type, which Amazon Bedrock lacks.